Technical skills, communication, leadership and problem-solving are given as examples of what an interview plan might treat as key competencies. Claude is instructed to define 4-6 of them for a role, and the plan's question bank and scorecard are then organized by competency. The instruction comes from interview-prep, a skill in the human-resources plugin of Anthropic's anthropics/knowledge-work-plugins repository.